Up to 72 hours can pass between an administrator selecting "Deploy" on an uploaded manifest XML file and assigned users seeing the add-in. Restarting the Office app may also be necessary. The place to check in Word is the Home ribbon, and the first use prompts a sign-in with Claude credentials. This timing and placement apply to Claude for Word when it is rolled out through a custom manifest deployment.